**What does Millennium's digital risk analyst run on, and how does it relate to the firm's existing Claude use?**

Two things power it: Millennium's proprietary data and Claude, Anthropic's AI model. According to Anthropic's August 2026 article on the partnership, the analyst is designed to tackle critical risk workflows at the investment firm. Claude and Claude Code were already in broad use at Millennium, and the digital risk analyst extends that use into risk management by helping risk managers expedite and enrich their analysis of risk positions.